Helen administers systems for a furniture manufacturer that uses Claude through Microsoft Foundry. A developer asks her how to check the format and size of a stored file. His draft puts the Foundry key in an `Authorization: Bearer` header, copied from a request to `api.anthropic.com`.

The operation that he wants is Get File Metadata, the beta files endpoint `GET /v1/files/{file_id}`, which returns a `BetaFileMetadata` object describing the file. On Microsoft Foundry, the key is sent in an `api-key` header, and the host is built from the Foundry resource:

```bash
curl https://$ANTHROPIC_FOUNDRY_RESOURCE.services.ai.azure.com/anthropic/v1/files/$FILE_ID \
    -H 'anthropic-version: 2026-10-21' \
    -H "api-key: $ANTHROPIC_FOUNDRY_API_KEY"
```

Helen points out two more details. The resource value comes before `.services.ai.azure.com`, and the path begins with `/anthropic` ahead of `/v1/files/$FILE_ID`. He fills in the three variables and runs the command.